In the `ant` CLI, `ANTHROPIC_BASE_URL` is the setting that keeps requests on a self-hosted Claude Managed Agents server. A developer exports it with the server URL that was given to `cma-server-admin login`:

```bash
export ANTHROPIC_BASE_URL=https://cma.example.com
```

The login also writes an `ant` profile named `cma-server`, but that profile does not replace the variable. When the variable is absent, `ant` can deliver a request to `api.anthropic.com` even if the profile was passed on the command line or activated. Whatever the request holds, including a key or a secret, is delivered there as well.